Fatima practices job interview answers out loud with Claude on the Free plan and lets Anthropic have the audio. She set a recurring calendar reminder to clear it out, figuring that it would otherwise pile up forever.

The reminder isn't needed for that. Anthropic keeps voice recordings shared from Claude voice mode and dictation for 30 days, after which it removes access and deletes them from its systems. If Fatima wants them gone sooner, she can tap "Delete shared recordings" or delete her Claude account at any time. Turning off Allow us to use your voice data only stops new sharing and leaves earlier recordings in place. Sharing voice recordings is currently available only in Claude for iOS and Android, on Free, Pro, Max, and Ultra plans.